After many turns, Tomasz's log-triage agent on the Claude API is hauling around old search results that stopped mattering long ago. He is considering a script that snips them out of the conversation by hand.

Context editing is the feature for this. It trims a long conversation by clearing old tool results or thinking blocks that the model no longer needs. On the 5.5 models (Opus 5.5, Sonnet 5.5 and Haiku 5.5), it leaves earlier thinking valid.

It has a cost if Tomasz also uses prompt caching, which stores content the model has already seen so later calls don't reprocess it. Each clear restarts the cache at that point, and the next call reads everything after it cold. Since a smaller input can also add calls or tokens downstream, he should test the change on his eval.